**Q: Going by the name, I assume the Invoices & Payments for GoHighLevel plugin can only touch billing. Right?**

No, its reach is wider than the name suggests. According to its listing in the Claude plugin marketplace, Invoices & Payments for GoHighLevel gives you all MakeBox tools for GoHighLevel, "not only invoices and payments." The listing puts the count at more than 700 actions. Those actions cover contacts, conversations, calendars, deals, workflows, emails, social posts, AI agents and more. So although most of the plugin's skills are about billing, the full MakeBox toolset for GoHighLevel comes with it, by the listing's account.